**`afkTimeoutMs` in `AskUserQuestion` output**

`afkTimeoutMs` is an optional integer in the output of Claude Code's built-in `AskUserQuestion` tool, as seen in the Python Agent SDK. It appears when the question dialog resolved automatically because the user was inactive, and its value is the length of that inactivity in milliseconds. If the user answered the questions, the key is absent from the result.

```python
"afkTimeoutMs": int | None  # set only when the dialog auto-resolved
```